Testing a commerce agent with the products you actually sell takes eval cases tied to your catalog, something to run them, and a check in your continuous integration (CI) pipeline. The Claude Code plugin for the open-source Claude for commerce blueprint produces all three as one eval suite: first cases written against your own catalog, a runner, and a replay gate for CI. To have the suite built, run `/author-commerce-evals`.